Lena, a graduate student in ecology, keeps forgetting to activate her virtual environment and ends up installing packages in the wrong place. She wants to try an agent that cleans up crashes in her analysis scripts, and she would rather not manage environments by hand again.

The Python Claude Agent SDK, which builds AI agents that work autonomously, can be installed with uv. This is a fast Python package manager that handles virtual environments automatically, so the setup has no separate create-and-activate step. Lena needs Python 3.10 or later. She installs uv first, moves into her project folder, and runs two commands:

```bash
uv init
uv add claude-agent-sdk
```

`uv init` initializes the project, and `uv add claude-agent-sdk` adds the SDK to it. Installing with pip is also supported, but on that route she would create and activate the virtual environment herself.